**Q: We were told the local Microsoft 365 connector can only read. Is there any way to let Claude take actions, and only some of them?**

It's read-only only while just read scopes are granted. To let Claude act through the local Microsoft 365 connector for Claude Desktop, an administrator adds write scopes to the `scope` field of the connector's `managedMcpServers` entry and consents them on the app registration. Partial access works: each write tool appears only when its scope is in the entry's list, so listing `Calendars.ReadWrite` without `Mail.Send` gives Claude the calendar write tools but not the tools that send mail. Keep the standard read scopes you still want in that list too. Taking the write scopes out of the list makes the connector read-only again.